A skeptical senior engineer reviewing an agent's conclusion has two questions: what proves it, and what else was considered? The findings file defined by the `incident-triage-runbook` skill, in Anthropic's "Ship Your First Managed Agent" workshop (anthropics/cwc-workshops), has a field for each. The agent writes this JSON file when it has been given an incident id, and the postmortem is built from it.

```json
"evidence": ["one fact per line, with the number or timestamp that proves it"],
"ruled_out": ["what you checked that turned out not to be the cause, and why"],
```

In `evidence`, every entry is a single fact accompanied by the number or timestamp that backs it. In `ruled_out`, the agent records the things it checked that were not the cause, along with the reason each was dismissed. The reviewer reads the first list for proof and the second for the discarded explanations.